A yoga instructor already has a finished carousel announcing her autumn classes, made with the CoDesign plugin from the Claude marketplace. The still version looks fine, but she would now like it to play as a short video.

CoDesign includes a skill named `animate` for this case. Its description in the plugin's listing says to use it when an existing CoDesign design should move. The listing gives sample requests that call for it: "animate this", "make it move", "turn this post/poster/carousel into a video", "motion version" and "make a loop of this". The condition is that the design already exists in CoDesign, and her carousel meets it. She can ask her agent to turn this carousel into a video, or say "make a loop of this" if she wants a loop.